**`client.skills.list(source="custom")`**

`client.skills.list(source="custom")` returns the custom skills in a workspace, meaning the skills uploaded there rather than Anthropic's pre-built ones. In the Anthropic Python SDK the skills are found in the response's `.data`. The Claude Cookbook custom Skills tutorial, published October 15, 2025, reads five fields from each: `id`, `display_name`, `latest_version_id`, `created_at` and `updated_at`. The call needs no beta header in SDK 2.x.

```python
skills_response = client.skills.list(source="custom")
skills = []
for skill in skills_response.data:
    skills.append(
        {
            "skill_id": skill.id,
            "display_name": skill.display_name,
            "latest_version_id": skill.latest_version_id,
            "created_at": skill.created_at,
            "updated_at": skill.updated_at,
        }
    )
```